**Q: I just opened the Federation part of the Claude API's beta organization reference. How much is in there, and how is it organized?**

It contains 13 endpoints, sorted into three groups by the resource they act on.

- **Federation issuers** have five endpoints: create, list, get, update and archive.
- **Federation rules** have the same five operations: create, list, get, update and archive.
- **Federation rule workspaces** have three endpoints: add, list and remove.

Issuer endpoints live under `/v1/organizations/federation_issuers`, and rule endpoints live under `/v1/organizations/federation_rules`. The workspace endpoints are nested beneath an individual rule, at `/v1/organizations/federation_rules/{federation_rule_id}/workspaces`. All 13 require an OAuth access token with the `org:admin` scope, and none of them accepts an Admin API key.